**I enabled the memory tool on the Claude API and assumed Anthropic would do the reading and writing. Instead the reply just ended with a request to view `/memories`. Is something broken?**

Nothing is broken. The memory tool runs on your side through the standard tool-use loop. Claude's reply closes with a `tool_use` block naming the operation it wants:

```json
{
  "type": "tool_use",
  "id": "toolu_01C4D5E6F7G8H9I0J1K2L3M4",
  "name": "memory",
  "input": {"command": "view", "path": "/memories"}
}
```

Your application performs that operation, puts the outcome in a `tool_result` block, and sends the conversation back, which lets Claude carry on. If you write the handler by hand, branch on the `command` field inside the block's `input` to decide which operation to run.